`HookCallback` is the type of a hook callback function in the Python Agent SDK (`claude-agent-sdk`). A callback takes three arguments: `input`, the strongly typed `HookInput` for the event; `tool_use_id`, an optional tool use identifier for tool-related hooks; and `context`, a `HookContext` with additional information. It returns an awaitable that resolves to a `HookJSONOutput`.

```python
HookCallback = Callable[[HookInput, str | None, HookContext], Awaitable[HookJSONOutput]]
```